Priya builds front-end apps and installs every command-line tool through npm. She wants Claude Code, Anthropic's terminal coding tool, to arrive the same way, but her laptop still runs an old Node.js release for a legacy project.

Claude Code is available as a global npm package:

```bash
npm install -g @anthropic-ai/claude-code@latest
```

The package requires Node.js 18 or later. On an older Node.js version, npm by default prints an `EBADENGINE` warning and completes the install anyway, so Priya will see that warning and should move to Node.js 18 or later to meet the requirement.

Two checks come first. She runs `npm --version`, because a version starting with `12` calls for the "Fix an npm 12 install" procedure in the Claude Code docs instead. She also leaves `sudo` off the command.